**Splitting plugin usage by surface**

Plugin activity is attributed on three surfaces only: Cowork, Claude Code, and Chat and Cowork unified (Cowork's features inside claude.ai chat). A per-surface breakdown of plugin usage in the Claude API therefore shows `cowork`, `claude_code` and `chat_cowork_unified`, and never `chat` or `office_agent`. Getting that label on the rows requires sending `group_by[]=product`, and a request without this grouping returns rows that lack it. The label is the `product` field of Get Plugin Usage (`/v1/organizations/analytics/plugins`).